A resource-less statement in the Claude for Office add-in's `access_policies` setting is one that has an `effect` and an `action` but no `resource`. It applies everywhere and is exactly equivalent to `disabled_features`, the flat list that switches features off for everyone. Anything an admin would put in `disabled_features` can therefore be written in `access_policies`. The following statement means that no user may author skills:

```json
{ "effect": "deny", "action": "skills.authoring" }
```